An amateur football league's Go app lets Claude move fixtures to new dates, up to a number of moves that the league secretary has pre-approved. The permission check decrements a shared counter. When one turn contains several move requests, more go through than were allowed.

The cause is how the Claude API Go SDK's tool runner (beta, `toolrunner` package) executes tools: the handlers for one turn run concurrently. An approval gate, meaning a check placed in a handler before the work, must therefore be safe to call in parallel. A mutex from Go's standard library protects this app's counter:

```go
var mu sync.Mutex
var movesLeft = 2

func approved() bool {
    mu.Lock()
    defer mu.Unlock()
    if movesLeft == 0 {
        return false
    }
    movesLeft--
    return true
}
```

The gate stays in the handler, because the runner always runs the tools and the surrounding loop can't deny a call.